A paraplanner notices that one of the firm's platforms answers in sentences rather than tables, and asks how many times Claude will go back for missing numbers. The alts-brief skill in Anthropic's Claude for Financial Advisors plugin sets a tight limit for an inline read, meaning one Claude finishes itself after the subagent dispatch failed or didn't return. Claude asks one question naming every field. If the answer omits fields and returned a session or conversation id, Claude asks once more on that id, naming only the missing fields. With no id, it asks nothing more. It never asks in a new conversation, never poses two questions at once in one conversation, and never sends a second follow-up, so a field still unstated is not available. A platform's provider file, where one exists, overrides these rules on wording and call counts.